**Question:** System prompt or user message: does it matter where I put a "think more" or "think less" hint for Claude?

**Answer:** It matters, because placement sets the scope. A line in the system prompt steers adaptive thinking (Claude's per-request choice about whether and how long to reason) on every turn. A line at the end of a user message steers only that turn, and the cached prompt stays as it is.

So a contract-review assistant that underthinks throughout needs the system prompt, while a chat with one tricky follow-up needs the user message. Either way, wording comes second. Choose the effort level first, and add guidance when Claude still thinks too little or too much at that level.